An overnight job at a private-equity data-room product loops through a deal's long contracts one after another, waiting for each summary from Claude Opus 5.6 before it sends the next request to the Claude API. By morning the progress bar is still far from full, and the developer suspects a bug.

The slowness can be ordinary. Long documents with a large number of tokens might require up to a minute for Claude to generate a summary, and a sequential loop adds those waits together. For large document collections, API calls to Claude can be sent in parallel so that the summaries complete in a reasonable timeframe.

Parallelism has a ceiling: Anthropic's rate limits determine the maximum number of API calls that can be performed in parallel. The developer should consult those limits before choosing how many contracts to process at once.